At a logistics company, two teams each deploy their own organization-level settings for Claude Code. Fatima, the administrator, notices that only the highest-priority set is in use. She also has to decide what happens to restrictions passed in by an editor that hosts Claude Code.

The first issue is handled by `managedSourcesBehavior`. A managed source is one of the places from which an organization deploys settings. This key composes every managed source the organization deploys, instead of using the highest-priority one alone.

The second is handled by `parentSettingsBehavior`. It applies or drops the restrictions that an SDK or IDE host passes when managed settings are deployed.

Both keys work only in managed settings. User, project, and local files (`~/.claude/settings.json`, `.claude/settings.json`, `.claude/settings.local.json`) are outside their scope, so Fatima sets them in what she deploys.